The inventory-planner skill in Anthropic's small-business plugin tells Claude to say which sales rate went into each number it reports. Stockout dates use the higher of the 7-day and 28-day rates, and reorder quantities use the 28-day rate. An owner who sees "running out on the 5.8 rate, ordered on the 4.1 rate" can override either one in seconds. The skill also forbids using one word, such as "planning velocity", for both, because the two numbers are different on exactly the items that matter most.